**Putting one more workspace on a telemetry destination's list**

A telemetry destination in the Claude API can keep a list of workspaces that determines which workspaces it covers. When one additional workspace needs to go on that list, the request is a POST whose path carries the destination's ID followed by the workspace's ID:

```
POST /v1/organizations/telemetry_destinations/{destination_id}/workspaces/{workspace_id}
```

This operation is named Add a Telemetry Destination Workspace. It applies only to destinations that have a list, which rules out those whose `workspaces.type` is `all`.